**True or false: four claims about Claude's mid-conversation system messages**

A mid-conversation system message gives Claude an operator instruction partway through a conversation, on the models that support it. Judge each claim before reading the verdict.

**"If the API accepts the position, the position cannot hurt the answer."** False for Claude Sonnet 5.6. Suppose a user asks for nothing but the total of an invoice, and a system message with tax rates follows the question. When a question wants only a calculation's result, instructions or reference text in a system message right after it can make Claude Sonnet 5.6 answer incorrectly. Put the tax rates before the question, inside that same user message.

**"Amazon Bedrock supports the feature on Claude Sonnet 5.6."** False for the platform named Amazon Bedrock, which is distinct from Amazon Bedrock (`bedrock-runtime`). Its Messages API support covers Claude Haiku 5.5, Claude Sonnet 5.5, Claude Opus 4.8, Claude Opus 5, Claude Opus 5.5, Claude Mythos 5, Claude Fable 5, Claude Mythos 5.1 and Claude Fable 5.1. Claude Sonnet 5.6, Claude Opus 5.6, Claude Fable 5.2 and Claude Mythos 5.2 are absent. All four are supported on `bedrock-runtime`, through InvokeModel only and not Converse.

**"Managed Agents and the Messages API send the instruction differently."** True. A Messages API request gains a message with `role` `"system"` in `messages`, placed where the instruction begins to apply. A Managed Agents session receives a `system.message` event.

**"A `system.message` event rewrites the agent's `system` field for one turn."** False on both counts. The agent's own `system` field stays fixed for the whole session, and the event governs its own turn along with every later one.